**Q: We cache a huge system prompt. Switching models after a refusal means caching it all over again, and I hate paying twice. Does Claude Platform have anything for this?**

Yes, fallback credit, a beta feature (header value `fallback-credit-2026-07-01`) built for that double-caching cost. A refused request sent with the beta can return a credit token. When you retry on another model, called the fallback model, and redeem the token, the tokens your refused request read from its cache are charged at the fallback model's cache read price. Without the token they would be charged at its cache write price. Read prices vary from model to model, so check the rate of the model you retry on. The feature itself carries no charge.